**Q: Claude Code said "Plugin is now active." after I installed the iMessage plugin, so I assumed I was finished, but my texts aren't showing up in the session. What did I skip?**

That message only confirms the install. A channel (the research preview feature that pushes messages from an MCP server into a running Claude Code session) doesn't run until you opt it in for the session with `--channels`. Exit Claude Code and restart with the flag:

```bash
claude --channels plugin:imessage@claude-plugins-official
```

Next, reconnect the plugin's MCP server at the Claude Code prompt so that it starts with Full Disk Access, the macOS permission it needs to read your Messages database:

```
/mcp reconnect plugin:imessage:imessage
```

Seeing `Reconnected to plugin:imessage:imessage` confirms that the server started. In Team and Enterprise organizations, channels must also be explicitly enabled.